"Setup by identity provider" and "Troubleshooting by identity provider" are two sub-collections inside the Claude Help Center's "Identity management (SSO, JIT, SCIM)" collection. Each contains 5 articles. The first holds setup guidance organized by identity provider (IdP), and the second holds troubleshooting guidance organized the same way. They complement the collection's general articles on single sign-on (SSO) and on JIT or SCIM provisioning.